**Preparing for tomorrow's review meeting**

An associate advisor has to brief a senior colleague before a morning meeting with a retired couple. He needs to understand their estate, spot anything missing from the plan, and produce a short document to take into the room.

All three jobs appear in the Claude marketplace listing for the Wealth.com plugin, which brings estate-planning data into Claude for financial advisors. With it, an advisor can ask Claude to:

- walk through a client's estate snapshot,
- flag planning risks and gaps,
- draft an executive summary that can be brought straight into a client meeting.

The associate could make the requests one after another in ordinary language, starting with the walkthrough and finishing with the summary. Wealth.com says the answers are grounded in the clients' actual documents and estate data.